Skills, in the view of Notion product manager Eric Liu, are more about how an agent does something than about whether it can do it. He used presentations as his example in a Q&A with Anthropic on Claude Managed Agents: the point of a skill is not knowing how to make a PowerPoint, but capturing "this is our flavor of PowerPoint. This is how we like it written."